The ten pre-built finance agent reference architectures from Anthropic are customizable templates for financial services workflows, and they are sorted into two groups of five. The research and client coverage group contains Pitch builder, Meeting preparer, Earnings reviewer, Model builder, and Market researcher. The finance and operations group contains General ledger reconciler, KYC screener, Month-end closer, Statement auditor, and Valuation reviewer.